**I've triple-checked the value my Claude Code mod returns from `settings.read` and it's valid, but the debug log still says `the answer for <key> is no value the key can hold`. How is that possible?**

Compare your value once more with the key's entry in the settings reference, and return one that the entry allows. If yours already fits, the bad value came from another mod's `settings.read` hook. Find that mod by turning off your other mods one at a time, asking your administrator for any that your organization deployed. After each one, start Claude Code from your shell with a new log path, followed by the flags the session started with:

```bash
claude --debug-file ./settings-read-2.log
```

Search each new log for `is no value the key can hold`. When the line disappears, the last mod you turned off was returning the bad value.